One in five practicing lawyers in South Korea, or 20%, took up a single AI legal assistant within 180 days. That share came to 6,000 users. Anthropic reports these adoption numbers in its customer case study on Law&Company, and the product they describe is SuperLawyer, the assistant that Law&Company powers with Claude.